`self-hosted-runner orchestrator` is the Claude Code subcommand that spawns on-demand runners in a self-hosted environment (public beta on Team and Enterprise plans). It shares five flags with the runner: `--api-url`, `--environment-secret-file`, `--hooks-dir`, `--health-port`, and `--log-level`. They keep the runner's defaults and, where the runner's flag has an environment variable, the same variable. The exception is `--hooks-dir`, which the orchestrator requires and which must contain a `spawn-runner` hook.

```bash
claude self-hosted-runner orchestrator --hooks-dir ./hooks
```